### The restart history must contain whole turns

The restart history is the message list passed to a new beta tool runner after a streaming failure in the Claude API's Python SDK. Each continued turn in it has two halves: the assistant message that requested tools and the `tool_result` user turn answering it. The API rejects a history in which a continued turn lacks its tool-result half. While iterating, the application obtains that half from `runner.generate_tool_call_response()` and appends it whenever it is not `None`.